A key inventory script at a consulting network shows each credential six times. It loops over six linked organizations, fetches their settings, and appends the keys found in every response.

The repetition is expected. In the Compliance API's effective organization settings response (`GET /v1/compliance/organizations/{org_uuid}/settings`), the `api_keys` array covers all Compliance Access Keys configured for the parent organization. Querying a different linked organization returns the same list. One exception applies: when the calling key is for a single organization, the array holds only that organization's keys.

With a key that covers the parent, the script can read `api_keys` from one response, or remove duplicates by each entry's `id`. With a single-organization key, the developer should label the output as that organization's keys and not as the parent's full inventory.